**Getting reasoning first, or a guaranteed shape, from Claude tool calls**

Two needs come up when combining tools with thinking on the Claude API. The first is a tool input or an answer that is certain to have a given shape, which strict tool use or structured outputs provide. The second is room for the model to reason ahead of its call. For that need, leave the call unforced and describe in the prompt the circumstances in which a tool such as `get_weather` should be used. The matching setting is `tool_choice` with the value `auto`.